**Our wrapper now adds `resumption` to every outgoing call. Retries carrying a fallback credit token started failing with `resumption_token_required`, and I have no resumption token to give. Help?**

Your wrapper is the cause. A fallback credit token comes from a request made without Resumable Messages, so the retry that uses it must also be sent without `resumption`.

In the Resumable Messages beta on the Claude API (header `resumption-2026-10-08`), this 400 `invalid_request_error` code has more than one cause. One of them is a request that has a fallback credit token and no resumption token. Sending a resumption token is the fix for the other causes. For yours, change the wrapper so that it leaves `resumption` off any retry that carries a fallback credit token.